A university's IT developer wants per-person rules for staff using Claude and has been keying them on email address. Inference hooks, available only to Claude Enterprise organizations, send the AI security server a prompt frame before inference, and its `actor` object names the principal the request is attributed to:

```json
{
  "actor": {
    "type": "user",
    "id": "user_01AbCdEfGhIjKlMnOpQrStUv",
    "email_address": "alice@example.com",
    "groups": [{ "name": "Finance" }]
  }
}
```

The object is discriminated on `type`, whose value here is `"user"`. The `id` is a tagged identifier that is stable across requests for the same account, which makes it a suitable key for per-person rules. Each of `id`, `email_address`, and `groups` can be null, so the server's lookup code has to handle a request where the chosen key is missing.